**Error handling alone misses safety refusals**

Code that watches only for failed requests will not notice when a safety classifier halts Claude Opus 5.6, because the Claude API returns an ordinary response in that case. The signal is inside that response: `stop_reason: "refusal"`. To learn which area triggered the stop, read the category, keeping in mind that it is named only if the refusal has one. That value lives in `stop_details.category`, written `StopDetails.Category` in C# and Go and `stopDetails.category` in Java and PHP.